# Troubleshooting: subagent calls don't show up in Claude Agent SDK logs

**Symptom.** An application streams messages from `query()` and should log each delegation to a subagent (a separate agent instance spawned by the main agent), but no log line appears.

**What to look for.** Delegation happens through the Agent tool. It shows in the stream as a `tool_use` block whose `name` is `"Agent"`, and the `subagent_type` field in the block's input identifies the subagent.

**Cause 1: only one tool name is matched.** The tools list in `system:init` calls this tool `"Task"`, while `tool_use` blocks call it `"Agent"`. Code that copies the name from the init list therefore misses current blocks. Before Claude Code v2.1.63, `tool_use` blocks said `"Task"` too, so a check for `"Agent"` alone misses those versions. Compare `block.name` with both values.

**Cause 2: the content path belongs to the other language.** Python exposes content blocks directly at `message.content`. In TypeScript, `SDKAssistantMessage` wraps the Claude API message, and the blocks are one level deeper, at `message.message.content`.

**Fix in Python.** Import `ToolUseBlock`, check that the message has content, then test the type and name of each block inside the message loop:

```python
from claude_agent_sdk import ToolUseBlock

if hasattr(message, "content") and message.content:
    for block in message.content:
        if isinstance(block, ToolUseBlock) and block.name in ("Task", "Agent"):
            print(f"Subagent invoked: {block.input.get('subagent_type')}")
```